**Q: My batching helper for Claude starts a new chunk after every 100,000 prompts. Is counting requests the only check it needs?**

Counting alone misses half of the limit. One batch in the Message Batches API holds up to 100,000 requests or 256 MB, so it is capped by size as well as by count. A chunk with far fewer than 100,000 requests can still be too large if the prompts are long, and a chunk of tiny prompts can reach the count cap while staying well below 256 MB.

Have the helper track both numbers and close the current chunk before either cap is crossed. Any workload larger than those limits does not fit in a single batch and has to be spread over several.